Hana, a lab manager, built a dashboard in Claude that tracks equipment bookings, and she would like researchers across the company to discover it without her sending links around. She also wonders what a colleague receives if they adapt it.

To get an artifact such as her dashboard listed on Claude's Explore page, which entered beta on December 9, 2026, Hana does two things: she shares the artifact with her company, and she keeps the Show on Explore setting on. Coworkers can then find it there.

Her second question has a specific answer too. When a coworker chooses Make your own and creates their own version, that version may include the files in Hana's artifact and any saved data that this coworker can see. The booking records a colleague can view in her dashboard may therefore travel into that colleague's copy.